**Q: Do I have to rebuild my agent from scratch to get its tools running on our own infrastructure instead of Anthropic's cloud sandbox?**

A rebuild isn't needed. In Claude Managed Agents (beta), the model, prompt, and tools are set on the agent, while the environment decides where tools and code run. The switch has three parts:

1. Keep the existing agent.
2. Create an environment of type `self_hosted`.
3. Reference that environment's ID in new sessions and deployments.

You also run a worker, the program that executes the agent's bash and file tool calls on your machines. Check first whether the agent uses cloud-only features, such as `file` and `github_repository` session resources or repository skill discovery, since those stop working in a self-hosted sandbox.